**Tracing the Below Tier Through a `k12-lesson-differentiation` Science Lesson**

Anthropic's `k12-lesson-differentiation` skill shapes support for below-level students (Group A) at several stages, across both the teacher plan and the worksheet.

**Stage 1: Grounding.** The plan's Three-Dimensional Map lists a conceptual prerequisite as a code plus a gist of ten words or fewer, and this entry grounds the Below scaffolds. A Forward Performance Expectation (PE), written the same way, does the parallel job for the Above extension. The map also names the practices and crosscutting concepts with short gists and the core idea in brief. The full PE text stays in the header, its only verbatim appearance.

**Stage 2: The worksheet.** Group A works on the same phenomenon and investigation as the At tier, with embedded scaffolds that fade: a structured observation sheet, a partial model template and a CER (claim, evidence, reasoning) sentence support at header level. By contrast, At keeps the original worksheet, at most lightly reformatted, with a standard CER prompt, and Above adds an extension and a counter-argument or rebuttal prompt.

**Stage 3: Each task.** At most one "For Task N — ..." scaffold block sits directly above the task, on this tier only. The task text is identical on all tiers and is pulled ahead of a workspace block:

```json
{"type": "from_shared", "key": "tN", "label": "N"}
```

**Stage 4: Conferring.** One note-style `callout` after the plan's tier table gives the misconception watch and conferring move, up to two sentences per level, never buried in cells or a paragraph.

**Stage 5: Follow-up.** Next Steps routes exit-ticket results. "Got it" links to the forward standard or upcoming lesson, "Almost there" gets a targeted small-group or conferring move, and "Needs re-teaching" gets a specific reteach strategy or, for a persistent gap, a Tier 2/3 flag.